**Treating a conflict as a receipt**

A florist chain's script has a shortcut: if the repeated publish of its bouquet-pricing plugin reports that the name is in use, it logs "already done" and moves on.

The shortcut is unsafe in the Plugins API on Claude Platform. After you resend Create a plugin, `409 plugin_name_taken` shows only that some plugin holds the name. Someone else may have made it.

The script should get the plugin that `details.plugin_id` names and adopt it only when both conditions hold. First, it is yours: `created_by` is an `api_actor` with your key's `api_key_id`, plus matching `release_notes` on its latest version if the key is shared or the ID is unknown. Second, its `created_at` is not earlier than the first attempt, with some allowance because your clock and the server's can differ. Otherwise it is an ordinary `plugin_name_taken` error.